**How old do you have to be to use Claude?**

*Question:* My younger brother is 16 and wants his own Claude account. I assumed it was like a lot of apps where teenagers can sign up. What's the actual cutoff?

*Answer:* The cutoff is 18. Anthropic requires all users to be at least 18 years old both to create a Claude account and to use one, so a 16-year-old doesn't qualify. The rule covers using an account as well as registering it. In the Claude mobile app, the requirement can show up as a minimum age message when the App Store or Play Store has identified the person as under 18 from their account information.